A warehouse inventory system stores nightly exports under machine-generated names like `tmp-83412`. Its Go developer renames each one on disk before sending it to Claude Platform so that the upload has a readable name.

Renaming is unnecessary with `anthropic.File()` from the Anthropic Go SDK. The helper wraps any reader and takes three arguments in order: the reader, a file name and a content type. Both values are then sent as given.

```go
file, err := os.Open("/exports/tmp-83412")
if err != nil {
	panic(err)
}
defer file.Close()
fileMetadata, err := client.Files.Upload(context.TODO(), anthropic.FileUploadParams{
	File: anthropic.File(file, "inventory.json", "application/json"),
})
if err != nil {
	panic(err)
}
fmt.Println(fileMetadata.ID)
```

After a successful upload, `fileMetadata.ID` holds the file's ID. Content held in a string works the same way when `strings.NewReader(...)` takes the place of the opened file.